**`readOnly` in a GitHub entry**

`readOnly` is a boolean in a GitHub entry of `managedMcpServers`, the managed-configuration key for MCP servers in Claude Desktop on 3P (third-party). Turning it on makes the bundled GitHub connector offer only read tools. The server registers no write tools at all, so none are available to Claude through that entry.

```json
{ "name": "github", "server": "github", "readOnly": true }
```